**CMEK setup roles across three Claude products**

CMEK, Claude's customer-managed encryption keys feature, asks for a different role in each product when Google Cloud KMS holds the key:

| Product | Role |
|---|---|
| Claude Platform | Organization Admin |
| Claude Enterprise | Owner or Primary Owner |
| Claude Models on Google Cloud (Anthropic managed) | `roles/claude.admin` IAM role |

On the Google Cloud product, the IAM role takes the place of Organization Admin, even though the other Claude Platform prerequisites still apply there.